Omar, a support lead at an online bookstore, has turned off a Claude API key called "Developer Key". A colleague asks which one, because three entries in their notes carry that same label.

The `APIKey` object that the Claude API's Disable API Key endpoint returns has a field that helps: `partial_key_hint`, a partially redacted hint for the key. It looks like this:

```json
"partial_key_hint": "sk-ant-api03-R2D...igAA"
```

Omar can pass the hint along so that his colleague can compare its visible characters with the key in their configuration. The field can also be `null`, so any tool that displays it needs a fallback. The object's `id`, such as `apikey_01BcDeFgHjKmNpQrStUvWxYz`, is always present and identifies the key.